Birdwatchers chat with an identification helper for a whole morning, adding one sighting after another. To keep the history cheap, the developer wrote a loop that strips a reuse marker from the previous message and attaches it to the newest one. The loop has already caused two bugs.

Automatic caching on the Claude Messages API makes it unnecessary. With one top-level field, `"cache_control": {"type": "ephemeral"}`, the system sets the cache breakpoint, the point where the stored prefix ends, on the last cacheable block of each request. When another sighting is appended, the breakpoint lands on the new last block, earlier turns are read from cache, and the new turns are written. No `cache_control` marker ever has to be moved or updated.

One platform is excluded: Amazon Bedrock (`bedrock-runtime`) returns a 400 error for the top-level field.